**Using a gcloud token to view telemetry destinations**

A team running Claude on Google Cloud (Anthropic managed) authenticates with a gcloud access token when it lists its organization's telemetry destinations. The shell prints the token inline into the bearer header, and the project comes from the `ANTHROPIC_GOOGLE_CLOUD_PROJECT` environment variable inside a URL that uses the `global` location.

```bash
curl https://claude.googleapis.com/v1/projects/$ANTHROPIC_GOOGLE_CLOUD_PROJECT/locations/global/claudeOrganization/invoke/v1/organizations/telemetry_destinations \
    -H 'anthropic-version: 2026-10-21' \
    -H "Authorization: Bearer $(gcloud auth application-default print-access-token)"
```

This is the Google Cloud way to call the beta List Telemetry Destinations endpoint.